A missed dangerous message leaves a teacher or administrator unable to address the student and step in quickly and appropriately. Over-flagging does damage too: needless or mistaken flags add noise, wear down trust and can cause a real concern to be overlooked, and false urgent alerts that land in designated action channels harm reputation. MagicSchool's Keanon O'Keefe laid out these two risks when Anthropic asked him about the cost of over-flagging on the K-12 platform.